**An expired signing certificate still takes up a slot**

Five years after a regional library system first linked its catalog MCP server to Claude Enterprise, requests start failing. The administrator finds one expired certificate authority (CA) on the MCP tunnel, plus another that nothing uses. A CA signs the server certificate that identifies the proxy to Anthropic.

Claude Enterprise MCP tunnels have two setup repairs: run setup again, or revoke an unused CA. Revoking matters here because a tunnel holds 2 CAs at most, and an expired CA counts until it's revoked. At that limit, setup can fail.

When the tunnel stack's setup component creates the certificates, it adds, views, and revokes CAs with a setup token. An Owner or Primary Owner creates that token in claude.ai with a lifetime of 1 or 7 days, then revokes it after setup.